The owner of a small agency lets an agent built with the Python Claude Agent SDK work unattended on client websites. One run went on much longer than planned and cost more than expected. Her developer now kills runs with a timer, which measures minutes and not money.

The `max_budget_usd` option sets a maximum spending limit in US dollars for an SDK session. Version 0.1.6 of the Python SDK added it to help prevent unexpected costs. When the budget is exceeded, the session automatically terminates.

```python
options = ClaudeAgentOptions(max_budget_usd=5)
```

This example limits a session to 5 USD. Because the session ends once it exceeds the limit, the developer picks an amount that leaves room for a normal job to finish.